**Does the Claude API preserved-thinking migration workflow come with any tooling, or do I write my own? And do I need to pip install things?**

It ships two scripts, `prefix_diff.py` and `drop_block_probe.py`, both under `shared/preserved-thinking-migration/`. They help you find and measure breaks in preserved thinking, the Claude API check that ties each `thinking` block's `signature` to the conversation that produced it, on models such as Claude Fable 5.2 and Claude Haiku 5.5. Both are dependency-free Python 3, so nothing has to be installed. Credentials are needed only for the live modes of `drop_block_probe.py`. Everything else runs without them, and neither script prints credentials.